**Cost to try Rampify in Claude?**

It is free to start. Using the Rampify plugin in Claude requires a Rampify account with a site added to it, and that account can begin at no charge. The metered part is data that Rampify buys, such as keyword volumes, which is paid for with data credits. You get 200 data credits free to start, and paid plans add a monthly allowance of credits. So before adding the plugin, create the account and add the site you want Claude to work on.